After being turned down for several jobs with no explanation, Priya wants to learn what she does well and where she falls short. She also wonders whether the companies behind simulation-based hiring intend to help applicants, or only employers.

Skillfully's roadmap, as Anthropic's case study described it, included both. Skillfully planned to expand Claude's role in giving job seekers personalized feedback and coaching, so candidates could understand their strengths and potential growth areas. It also planned to use Claude to power new automations that help employers deliver a brand-positive candidate experience at a global scale. These were plans at the time of the case study. CEO Brett Waikart said the company wants interactions "where people can truly showcase their abilities and feel seen for who they are."